An application that sends Claude the same opening content again and again can avoid having that content fully processed on every call. The Claude API can pick up from a prefix it handled recently, which makes repetitive tasks and prompts with stable parts significantly faster and cheaper. The feature that provides this behavior is called prompt caching.